Kwame is writing failure messages for his company's room-booking MCP server. Describing each problem is easy, but he stalls on what Claude should be told to do about it.

The question that settles it is who can fix the problem. There are three common answers for an MCP tool's error message.

If Claude can fix it, the message gives the correction: "Rooms can't be booked at 2 a.m. Use a 24-hour clock, such as 14 for 2 p.m."

If the person using Claude has to decide, the message sends Claude back to them: "The office is closed on January 1. Ask the staff member to choose another day."

If neither can fix it, as when the booking API is down whatever Claude changes, the message says so: "The booking API isn't responding. Tell the staff member to try again later."